**My instinct is to untick every exception for maximum strictness. Should "access this settings page from any IP address" stay off in Claude's IP allowlist?**

Anthropic recommends the opposite: select it. The checkbox lets admins (Claude Console) or owners (claude.ai) open the allowlist settings from any address, so a bad list can be repaired from anywhere. From a disallowed address, they can reach only those settings. Your concern is still real: an attacker who compromises an admin's or owner's session could update the allowlist from a remote location. If your organization has set up the Compliance API, its Activity Feed records changes to the allowlist, which lets you audit them. IP allowlisting is in beta, and its settings can change.